Marcus, an employment lawyer at a retailer, answered the questions about a new claim in a hurry between meetings. He suspects he gave the wrong response deadline and worries that the error is already saved.

The `/matter-intake` skill in the litigation-legal plugin, from Anthropic's claude-for-legal repository, includes a confirmation step before anything is written. It tells Claude to show the user two things: the structured row bound for `_log.yaml`, the log of all matters, and the content of `matter.md`, the narrative intake file for this matter. The prompt that accompanies them reads:

> Here's what I'll write. Flag anything wrong or thin before I commit.

This is the point where Marcus can check the `next_deadline` value in the row, correct it, and add detail to any part of the narrative that looks thin.